Café owners who order from a wholesale bakery ask its agent about one product and then, almost always, about another. The developer has begun sketching a "memory" string that recaps the first exchange for the second request. The agent is a Python loop on the Claude API with `claude-opus-5-6` and adaptive thinking.

No recap is needed. The `messages` list from the first question already holds Claude's earlier thinking and the tool results, so the next question joins that list:

```python
messages.append({"role": "user", "content": question})
```

After that line, the existing loop runs as before, with the same request settings. Since previous results are in the history, `claude-opus-5-6` can skip lookups it has already made, such as a delivery schedule fetched for the first product. The one rule is to keep adding to the list and leave earlier entries unedited.